**Which API call lets Claude invoke tools from code**

Updating tool definitions is not the only change needed for Claude to call tools from the code execution environment, because the request itself must change as well. In the Anthropic Python SDK, as described by the Claude Cookbook on November 24, 2025, the call has to go through the beta messages API and carry a beta identifier. The method is `client.beta.messages.create`, and it takes this argument:

```python
betas=["advanced-tool-use-2025-11-20"]
```

Both are part of the setup for Programmatic Tool Calling (PTC) on the Claude API.